A text search across a tax-free-shopping guide's agent code returned hits for `fdrl_` and `ANTHROPIC_WORK_SECRET`, and the developer nearly dismissed both because neither looked like an API key. In an audit of Claude Managed Agents (beta) `limited` cloud sandboxes, every credential type counts, because credentials other than API keys can also fail on the restricted Claude API calls. Each search string identifies a type:

| Credential | Search strings |
| --- | --- |
| API keys and Claude Code routine tokens | `ANTHROPIC_API_KEY`, `sk-ant-`, `claude_code/routines` |
| Claude API access tokens | `ANTHROPIC_AUTH_TOKEN`, `ANTHROPIC_PROFILE`, `fdrl_` |
| Self-hosted worker credentials | `ANTHROPIC_ENVIRONMENT_KEY`, `ANTHROPIC_WORK_SECRET` |

So the `fdrl_` hit points to an access token and `ANTHROPIC_WORK_SECRET` to a self-hosted worker credential. The developer runs all eight strings over the files, repositories, agent prompts and deployments that sessions use, then finds the sandbox code that calls the Claude API with each credential.